**The `version` argument of `client.beta.agents.update`**

In Claude Managed Agents, the `version` argument of `client.beta.agents.update` (Anthropic Python SDK, `beta` namespace) takes the agent's current version. Passing it confirms that you are updating from a known state. If another process has updated the same agent concurrently, your update is rejected, so the other process's change is not silently overwritten. One place to get the current value is the object returned by `client.beta.agents.retrieve`. Here `client` is an `Anthropic()` client and `agent` is an existing agent object.

```python
retrieved = client.beta.agents.retrieve(agent.id)
updated = client.beta.agents.update(
    retrieved.id,
    version=retrieved.version,
    system="You navigate GitHub repositories. Be terse.",
)
```